**Reserved prefixes only matter for tools created from now on, correct? Our older agent has `ant__notify`, and I planned to leave it alone.**

Leaving it will cause trouble. In Claude Managed Agents (beta), an existing custom tool whose name starts with `ant__` has two effects. New sessions on that agent are refused with a 400 error. The agent also accepts an update only when the update sends `tools` (`Tools` in the C# and Go SDKs) without that name, so an unrelated change won't go through by itself. Sessions that already exist are unaffected.

The fix belongs in your next update: send the tool list with `ant__notify` either dropped or renamed. The replacement name can't start with `ant__` or `mcp__`, or match a built-in agent tool.